**When a policy demands that Anthropic Human Review stay off**

Say an organization's policy requires Anthropic Human Review to be off, and an administrator tries to take a workspace off Enterprise Frontier Safeguards (EFS, in beta) through the Admin API, with `safeguards_storage` set to `internal` and `human_review` set to `enabled`. If that workspace keeps Sealed Safety Data, Anthropic rejects the detach. A policy requiring customer-owned storage produces the same rejection. The policy has to change before the request goes out. The error code for this refusal is `workspace_policy_violation`.